# Design Note: An Observability Dashboard on the Anthropic Java SDK

**Goal.** One internal dashboard shows spending, user activity, refusals and telemetry delivery for an organization that uses Claude. The target is Anthropic Java SDK 3.25.0 or later, because the latest data that the dashboard needs arrived in that release.

**Spending panel.** Data comes from the usage and cost reports. Version 3.22.0 (2026-12-14) added chat and session tags to those reports, put Claude Meetings in the product filter, and added `allow_on_chats_and_sessions` to Project tag keys. Claude Science joined the product filter in 3.25.0 (2026-12-18).

**Activity panel.** Three analytics additions feed it:

- plugin IDs in organization plugin analytics, from 3.23.0 (2026-12-16)
- each user's tagged request count in the analytics users report, from 3.24.0 (2026-12-16)
- connector file upload and download counts in user analytics, from 3.25.0

**Refusal panel.** Version 3.22.0 added the refusal category to the client's OpenTelemetry spans, a span being the trace record of one operation. The panel groups spans by that category.

**Delivery panel.** Telemetry destinations became available outside beta in 3.23.0. That release removed deprecated fields from the beta resource, which stopped sending a beta value by default and took on the same fields as the generally available API. The panel reads these paths:

```text
delivery_health.traces.last_error
delivery_health.traces.last_error_at
delivery_health.traces.last_success_at
```

The older location, directly under `delivery_health`, is not used. When the dashboard logs a deleted destination, it records `telemetry_destination_id`, which the delete response has in place of `id`.